`schema_enforcement_failed` signals that a Claude Sonnet 5.6 response doesn't match the schema supplied for structured outputs or strict tool use. Such mismatches are rare, but an application should read the stop reason first and handle the failure before it parses the JSON or executes a strict tool call. Code written for Claude Sonnet 5.5 has never received this value, since that model doesn't return it. Amazon Bedrock differs from the stop-reason behavior: the same mismatch comes back there as an error.